**Q: Is there a quick checklist for a Zoom Video SDK app on Windows that I can run before I start digging through logs?**

Yes. The partner-built Zoom plugin in Anthropic's GitHub repository anthropics/knowledge-work-plugins includes one, titled the Video SDK Windows 5-Minute Preflight Runbook. Its path is `partner-built/zoom-plugin/skills/video-sdk/windows/RUNBOOK.md`. The Zoom plugin is a Claude plugin for planning, building and debugging Zoom integrations, and this runbook opens with the instruction "Use this before deep debugging." It walks through confirmations about the integration surface, credentials, lifecycle order, event handling and cleanup, then adds quick probes and a short decision tree for a Zoom Video SDK integration on Windows.